Franchise owners of a laundromat chain see a table of recurring reports, each a scheduled job on Claude Managed Agents. One row vanished from the active list although nobody touched that job, and the owners want a history explaining every change.

A scheduled deployment reports its lifecycle through six webhook types:

- `deployment.created`: the deployment was created.
- `deployment.updated`: properties changed, for example an edited schedule.
- `deployment.paused`: paused by request, or automatically after a scheduled run's non-recoverable error.
- `deployment.unpaused`: the schedule resumes.
- `deployment.archived`: archived directly, or as a result of archiving or deleting the agent.
- `deployment.deleted`: permanently deleted, with no object left to fetch.

The untouched row fits the indirect path of `deployment.archived`, so subscribing to `agent.archived` and `agent.deleted` as well helps explain it. Webhooks are not a durable log, so reconcile the history by listing or fetching deployments.